# Troubleshooting: a Claude Code cross-session message never arrived

Cross-session messaging lets Claude send text from one Claude Code session to another with the `SendMessage` tool. When the other session shows no sign of a message, work through these causes.

**The session doesn't qualify.** Check the version: macOS and Linux, including Linux inside WSL 2, need v2.1.224 or later, and native Windows needs v2.1.234 or later. Provider requirements also apply. Searching for an enable option won't help, because a qualifying session has messaging on already.

**The target is missing from the `@` typeahead.** That picker (v2.1.232 or later) offers your other live sessions on the current machine. For a cloud or Remote Control session, ask Claude to list your sessions beyond this machine. Such a session shows up only once Claude has listed or messaged them.

**Claude Code declined to send.** It refuses messages that are too large, too frequent, or aimed at a target it won't deliver to. Examples:

- The text exceeds the size cap.
- A rapid burst to a local session has hit what that session's inbox accepts.
- A session beyond this machine is listed as unable to receive cross-session messages.
- A reply target on this machine fails a safety check, for instance by being symlinked.

**The receiver stopped it.** Each session checks an incoming message against its own inbound controls, the rules governing what it accepts from other sessions. There are three results. *Delivered* means the receiving Claude got it. *Held* means it was set aside and will be delivered when you approve it or when a later permission mode or settings change allows it. *Refused* means it was dropped undelivered.